**How to start a balance validation with the TRES Finance plugin**

The `tres-asset-balance-validation` skill, part of the TRES Finance plugin for Claude Code, is meant to trigger on requests to validate, verify, cross-check or audit TRES balances against DeBank or on-chain data. "Validate my balances" is one such request. The opening steps run as follows.

1. **Meet the three prerequisites.** You need TRES Finance access authenticated via `get_viewer`, a DeBank API key (according to the skill, a free key is available at cloud.debank.com), and at least one `0x...` EVM wallet tracked in TRES.

2. **Authenticate.** The skill's first step is a call to `get_viewer`, which confirms the organization name.

3. **Fetch wallets and balances, without positions.** The skill warns that the TRES GraphQL `internalAccount` query times out for large organizations if it asks for `balances` and `positions` together. The work is therefore split into two queries, and the first one looks like this:

```graphql
query {
  internalAccount {
    results {
      id
      name
      identifier
      isExchange
      platforms
      balances {
        amount
        asset {
          symbol
          contract { identifier }
        }
        fiatValue { value unitPrice fiatCurrency }
      }
    }
  }
}
```

4. **Convert the amounts.** TRES returns the `amount` field as a string, not a number. Apply `float()` to it before doing any arithmetic.